Before planning a deployment of self-hosted Claude Managed Agents, find out whether any Claude Console organization that you belong to has been given access. When one has, signing in to the Claude Console and switching over to that organization is the step to take. When none has, access has to be requested, and the request goes to your Anthropic account team.